**Q: I seem to remember that Claude Code worked with a Max subscription before Pro users got it. Do I have the order right?**

You do. Claude Max came first: version 0.2.96 of Claude Code made the tool usable with a Claude Max subscription, which was before general availability in version 1.0.0. Claude Pro subscribers were added later, in version 1.0.11. That same 1.0.11 release also added the `/upgrade` command, whose purpose was smoother switching to Claude Max plans. The sequence in the Claude Code changelog is therefore Max support in 0.2.96, then Pro support and `/upgrade` together in 1.0.11.